**What a mod's hooks can see in Claude Code 2.1.290**

Claude Code is Anthropic's agentic coding tool for the terminal. Plugins and mods extend it by registering hooks, which are pieces of code attached to named events such as `turn.step` and `tool.check`. Version 2.1.290 gave these hooks more information and made some of their failures easier to see.

The result of a mod's `turn.step` hook gained `serverToolUses`. This field holds the tool calls that the API ran itself (the advisor). Every entry carries an id, a name, an input, a start and an end.

The `tool.check` event, which covers permission checks on tools, gained two fields. With `agentId`, a plugin hook can distinguish a check made for a subagent from one made for the main session. The second field, `ceiling`, appears in both the question and the verdict that a mod's `tool.check` hook reads, and it names the approval that an organization requires for the tool.

Authoring tools changed as well. The command `claude plugin validate` began listing each hook that a mod registers at a gating site, together with whether that hook has a `.catch`; under `--json`, the list appears as `gatingHooks`. The plugin hooks typings gained the types `ThemeKey` and `Color`, which let an editor list the theme colors that a mod's drawing can name.

Two behaviors changed at run time. Long text in plugin hooks is clipped and logged, where it used to be refused or dropped silently. When another mod denies a `$.process.spawn` call after the child process has run, the rejection states that the call ran and that a plugin withheld its result.